**Q: I assumed that on a competitor comparison slide the company we're pitching should be formatted just like its rivals, so the table looks neutral. Is that what the pitch-deck skill in anthropics/financial-services recommends?**

A: No, it recommends the opposite. The content mapping reference (`slide-templates.md`) in the Pitch Agent plugin's pitch-deck skill says the subject company, meaning the company the slide is about, should be visually distinguished from its competitors on a competitive landscape slide. It offers four example techniques: bold text, a different background color, a border, or a position in the rightmost column. The point comes up again in the slide's verification questions, one of which reads "Is the subject company visually distinguished?"